A grant officer once opened a reviewed proposal and found whole paragraphs struck out and retyped when only a word or two differed. She wants edits she can read at a glance. The docx skill, an example of custom instructions for Claude in Anthropic's November 19, 2025 article "How to create Skills", addresses this with a principle called "Minimal, Precise Edits". When Claude implements tracked changes in a Word document, it marks only the text that actually changes. The skill's stated reason is that repeating unchanged text makes edits harder to review and appears unprofessional. Each replacement is therefore broken into four parts: [unchanged text] + [deletion] + [insertion] + [unchanged text]. The words on either side stay unmarked, and only the removed and added words appear as changes.